The AWS Console, rather than the Claude Console, is where some developers go to create the key they send with requests to Claude. This applies to anyone working with Claude Platform on AWS, which uses keys of its own. If that is your setup, the usual instruction to create a Developer API key in the Claude Console gives way to creating the key on the AWS side.